**Choosing a federation scope to call tunneled MCP servers**

Sending Messages API requests to a private Model Context Protocol (MCP) server behind a research-preview MCP tunnel on Claude Platform takes a different scope from setting the tunnel up. If you authenticate with a Workload Identity Federation token, it must be for the tunnel's workspace and carry either `workspace:developer` or `workspace:inference`. A token holding only the tunnel setup scope has no Messages API access, and that scope is `workspace:manage_tunnels`.